**Format for the Agent Proxy redact/strip variables? Do wildcards work?**

All three settings of the self-hosted Agent Proxy take names separated by commas, such as `Cookie,X-Api-Key` for headers or `api_key` for a query parameter. A prefix ending in `*` works only in `SELF_HOSTED_AGENT_PROXY_STRIP_HEADERS`. The two redact settings, which mask values in the check sent to Anthropic, need every name written out in full, and a header name containing `*` in a redact setting stops the proxy from starting.

```
SELF_HOSTED_AGENT_PROXY_REDACT_HEADERS=Cookie,X-Api-Key
SELF_HOSTED_AGENT_PROXY_REDACT_QUERY_KEYS=api_key
SELF_HOSTED_AGENT_PROXY_STRIP_HEADERS=X-HTTP-Method*,X-Original-*
```